**Q: vAST: what's the acronym, and is it Claude-only?**

vAST stands for viaNexus Agentic Service Technology, and it is not limited to Claude. It is the technology that powers the MCP server of viaNexus, a financial data marketplace. viaNexus describes that server as an agent-ready financial data layer built for LLMs and autonomous AI agents. The environments it names are Claude, Cursor, ChatGPT and custom Python/TypeScript environments. A team running its own agent written in Python or TypeScript is thus among the intended users, as is someone who adds viaNexus vAST from the Claude marketplace.